**Q: Having seen our Claude app's eval results, I'd like to drop a few zeros that look broken. Reasonable?**

The zeros may well be anomalous, but the timing is wrong. An example of an anomalous zero is an attempt that completed with score 0 at a wall-clock time and request count far below the task's normal floor. The rule for removing such attempts, the scrub predicate, should be pre-registered: decided before any scores exist, not after looking at them. In a hill-climbing run, fix that predicate up front, then report both numbers, the raw score and the scrubbed score, so readers can see what the rule removed.